A calendar-scheduling agent integrates with a provider that has more than one OAuth flow. The developer isn't sure which token URL to enter, and figures she can guess now and correct it later if renewals fail.

That plan doesn't work for an `mcp_oauth` credential, the vault credential type in Claude Managed Agents (beta) for MCP servers using OAuth 2.0. Its `refresh` block lets Anthropic renew the access token on expiry, and Anthropic sends every refresh request to the URL in `refresh.token_endpoint`. The field can't be changed after the credential is created. Before creating the credential, she should identify which OAuth flow issued the refresh token she holds, then set `refresh.token_endpoint` to that same flow's token endpoint.